# Deploy Meta in the QuickDesign CLI: An Overview

The QuickDesign CLI (`@quickdesign/cli`) includes a command group named Deploy Meta, invoked as `quickdesign meta …`. It wraps the `/api/deploy-meta/*` routes of QuickDesign's BFF, the backend that these commands call. The QuickDesign skill in the `anthropics/claude-plugins-community` repository documents it for Claude Code agents.

Deploy Meta has two halves. The publish half turns designs from a user's library into Meta ads. The analytics half reports on how the user's own Meta ads perform.

Both halves share one prerequisite: the user's Meta (Facebook) account has to be connected to QuickDesign before any subcommand works. The connection is an OAuth authorization done in the QuickDesign app, and the CLI offers no flow for it. When a command returns `No valid Meta access token found`, the user opens app.quickdesign.io/deploy-meta, completes the "Connect Meta" step and runs the command again.

Publishing follows a safety model. `quickdesign meta publish` creates the campaign, the ad set and every ad with status=PAUSED, so no ad delivers and no budget is spent until the user activates the campaign in Meta Ads Manager. The skill instructs Claude to tell the user this after every publish, since it reassures them and also names a manual step they must take.

On the analytics side, two commands differ in scope and freshness. `quickdesign meta insights` queries the live Meta API, takes 10–30 seconds, and returns an account-level timeseries compared with the previous period. It accepts a preset or a `--since`/`--until` date range. `quickdesign meta report` breaks results down per creative, but it is cached and may lag reality.

```bash
quickdesign meta insights --account act_X --preset last_30d --human
quickdesign meta report --account act_X --preset last_30d --human
```